**Q: If I share our acceptable use policy during ai-governance-legal setup, am I right that what it promises and forbids carries over into later reviews?**

That's correct. The `cold-start-interview` skill in Anthropic's ai-governance-legal plugin tells Claude to read the company's AI or acceptable use policy and extract every commitment and prohibition in it. The skill's stated reason is that these bind every impact assessment and every vendor review, and that the impact assessment skill needs to check new use cases against stated policy. In the interview, Claude describes the policy to the user as the document that shows their committed positions.